Compliance Access Keys and Console Admin API keys, the two key types used with the Compliance API, should be handled the way production database credentials are handled. Store them in a secrets manager. Never put them in source control, and never put them in SIEM forwarder configuration.